Results saved under `variant_a/` never reach the report of a `/claude-api build-eval` eval, and nothing warns the developer about it. The report builder silently passes over every directory whose name falls outside its accepted pattern, so a suffix like the one in `v1-better-prompt` is enough to hide a whole version of the Claude app. Only two forms match: the literal name `baseline`, and `v<N>`, meaning the letter `v` followed by a number (`v1`, `v2` and so on).